**Telling a denied skill command from a failed one**

A Claude Code skill can inject dynamic context through a shell command written as `` !`<command>` ``, and two similar errors cover what can go wrong. If the permission check refuses the command, it never executes, and the message is `Shell command permission check failed for pattern "..."`. If the command executes and then fails, the skill's invocation aborts, whichever skill it is, and Claude Code reports `Shell command failed for pattern "..."`.